**Turning on logs and crash dumps for a Zoom app on Windows**

The default log file size in the Zoom Meeting SDK for Windows is 5 MB, and the `unsigned int` field `uiLogFileSize` changes it. Logging itself is switched on by the boolean `enableLogByDefault`, while a separate boolean, `enableGenerateDump`, switches on crash dumps. To keep logs in a custom folder, a developer puts the path in `strLogFileFolder`, a `const wchar_t*`. According to the Windows reference of the Zoom plugin in Anthropic's knowledge-work-plugins repository, all four settings belong to the `InitParam` structure, declared as `tagInitParam`.